**An account that blocks a Zoom Meeting SDK application**

When an account is blocking a Meeting SDK application, the Zoom Meeting SDK error code for it is 6603. The Zoom plugin's troubleshooting guide for the Windows SDK (v6.7.2.26830, in the anthropics/knowledge-work-plugins repository) includes this code in its table of OBF and anonymous join errors, the table that goes with the 2026 token enforcement dates. The identifier attached to 6603 is `RESULT_UNKNOWN_ERROR`.